Samuel coaches workshop facilitators, and he wants them to prepare an agenda in the Zoom desktop window before a session, then see that same agenda once the meeting begins.

The Zoom Apps SDK supports this, according to the Zoom plugin's zoom-apps-sdk skill in anthropics/knowledge-work-plugins. Two instances of a Zoom App can run simultaneously: one in the main client and one in the meeting. To sync them, the app uses `connect()` together with `postMessage()`. The skill gives this very pattern as its example: do pre-meeting setup in the main client and use it in the meeting.

For Samuel's agenda tool, the skill recommends two documents. `examples/app-communication.md` covers `connect` and `postMessage` between instances, and `concepts/running-contexts.md` covers multi-instance behavior.